Before the Python spreadsheet examples can run, a virtual environment has to be created and activated and the dependencies installed into it. On Windows the sequence looks like this:

```bash
cd agent
python -m venv .venv
.venv\Scripts\activate
pip install -r requirements.txt
```

Outside Windows, activation is done with `source .venv/bin/activate`. These commands, which call for Python 3.9 or later, prepare the `agent/` folder of the Excel Demo, the Electron desktop sample that Anthropic built on the Claude Agent SDK for local development only.